**Late result: what shares the message**

A late result, the delayed `tool_result` for an async call on the Claude Messages API, travels with different content depending on Claude's most recent response:

| Last response | Where the late result goes |
| --- | --- |
| Has tool calls | In the message that answers those calls |
| Ended the turn | It can be the whole `user` message, unless the response was empty |
| Has a server tool call or MCP connector call with no result yet | Separate rules apply |